Where does the parsed result end up after Claude extracts fields from text? Consider Python code that uses structured outputs on the Claude API, so the response follows a schema. It calls `client.messages.parse()` from the Anthropic Python SDK, passes a Pydantic class as `output_format`, and stores what comes back in `response`. To see or use the extracted values, that code reads `response.parsed_output`.

```python
import anthropic
from pydantic import BaseModel


class Invoice(BaseModel):
    date: str
    total_amount: float


client = anthropic.Anthropic()
response = client.messages.parse(
    model="claude-opus-5-6",
    max_tokens=4096,
    output_format=Invoice,
    messages=[
        {
            "role": "user",
            "content": "Extract invoice data from: Date: 2024-01-15, Total: $500.00",
        }
    ],
)
print(response.parsed_output)
```